**Quick check on Claude's threshold compaction: ZDR? HIPAA?**

Zero data retention (ZDR): eligible, with restrictions that apply to Covered Models. HIPAA: not eligible. The two statuses are separate and come out differently for this feature, so the ZDR answer tells you nothing about the HIPAA one. Threshold compaction is the beta Messages API feature, enabled with the beta header `compact-2026-01-12`, in which the API summarizes older context automatically once input tokens reach a trigger. When you record its ZDR status, keep the qualifier attached, because "eligible" alone leaves out the restrictions for Covered Models. Both statuses apply to `/v1/messages` requests that use `context_management`.